**`plugins.delete`: result, limits and the Git exception**

`client.organization.plugins.delete(plugin_id)` in Python sends `DELETE /v1/organizations/plugins/{plugin_id}` to the Claude Enterprise Plugins API and receives:

```json
{
  "type": "plugin_deleted",
  "plugin_id": "plugin_01Hq3vX8kZcN2mB7pR4tY9wL",
  "id": "plugin_01Hq3vX8kZcN2mB7pR4tY9wL"
}
```

Once that arrives, no read shows the plugin, its versions or their files, and members are no longer served it. The action cannot be reversed and cannot be aimed at one version. A plugin in a Git-synchronized marketplace gets `400`; take it out of the repository or remove the marketplace in claude.ai.